The build-dashboard skill, from the data plugin in Anthropic's knowledge-work-plugins repository, has DOM performance guidelines, where DOM (Document Object Model) means the elements that make up the page in the browser. One of them concerns data tables: a table should be limited to 100-200 visible rows. If the dataset has more rows than that, the skill calls for adding pagination.